**Can a Zoom command reach someone in another session?**

A participant in one Zoom Video SDK session cannot use custom commands to reach a participant in a different session. Sender and receiver have to be in the same session for the data to pass between them. According to the partner-built Zoom plugin's Linux guide in Anthropic's knowledge-work-plugins repository, this boundary is a property of the SDK's command channel, which the guide calls session-scoped because it does not extend across sessions.